**Q: Has anyone built a way to wire Anthropic's commerce blueprints to an existing merchant store?**

One commerce company quoted in Anthropic's article "Building commerce agents with Claude" said it is doing that. It is building on Anthropic's blueprints, the reference shopping and merchant agents, with a reference storefront implementation that connects them to a merchant's store through Catalog, UCP and Shop Sign-in. According to the company, merchants can use Claude to build agents that help customers find products, check out and get answers about their orders. Its stated reason is that it wants its merchants to be everywhere customers are shopping, which it said increasingly means a conversation with an agent.